# Worked example: setting up a plugin and a connector in Claude

Priya uses Claude on the web, Cowork and Claude Code. Her organization has distributed a plugin through a marketplace, and she wants it along with a connection to a service her team uses.

**Finding the plugin.** Priya goes to Customize > Plugins and opens the Discover tab. That tab shows the available plugins, and plugins an organization has distributed through a marketplace are included, so the one she needs is there.

**Adding it.** She selects the plugin and clicks "Add." The plugin is now saved to her account.

**Using it.** A plugin carries skills and commands, and since it is saved to her account, she can reach them in chat on the web, in the Chat tab of Claude Desktop, and in Cowork. Claude Code works too, with one condition: the session must be signed in with the same Claude account that she added the plugin to.

**Connecting the service.** Next she switches to the Connectors tab, which shows the catalog of services Claude can be connected to. She finds her team's service and clicks "Connect," which starts the authentication flow.

**Cleaning up later.** When the project ends and she no longer wants the plugin, Priya opens it and selects "Remove" to take it off her account.